**Will the release of `anthropic` 1.x break our Python 3.9 Docker image overnight, and what has to change when we do adopt it?**

Nothing breaks while you stay on 3.9: `pip` simply keeps resolving the last 0.x release of the `anthropic` Python SDK. You just won't get 1.x, whose minimum is Python 3.10.

Adopting 1.x means raising the 3.9 floor wherever the project declares or tests it:

- `requires-python = ">=3.9"` in the manifest
- trove classifiers, the supported-version labels in package metadata
- a `3.9` entry in the CI matrix
- tox or nox environments
- the `python:3.9` base image you mentioned

Dropping 3.9 is a decision for the project's owners, so propose the floor bump and the CI matrix edit as their own change.